**Claude Enterprise inference hooks: which types exist, and are they still beta?**

There are two types, and both were generally available as of Anthropic's November 5, 2026 announcement. An inference hook links Claude to an organization's data security tools so that existing policies can be applied as people use it. Prompt hooks take prompts from supported Claude products and send them to your security tool for a check. Pre-tool-call hooks act on tool calls in supported Claude products, checking each one before it runs. Both types apply only to supported products.